Claude Science is a beta feature that gives Claude a set of tools for scientific research. With it, Claude can write and run analysis code, search scientific databases, and connect to remote compute, among other tools. Each result is stored along with a record of how it was produced. The feature is rolling out on the Pro, Max, Ultra, Team, and Enterprise plans, and on Team and Enterprise an Owner or Primary Owner has to enable it.